"What goes on the front page?" asked a new research coordinator setting up a protocol for an NIH-funded device trial. The answer is laid out in FDA-Clinical-Protocol-Template.md, which ships with the clinical-trial-protocol skill in Anthropic's anthropics/healthcare repository. Angle brackets mark what to fill in:

```
<Title>
Protocol Number: < Number>
National Clinical Trial (NCT) Identified Number: <Number, if available>
Principal Investigator: < Principal investigator>
<IND/IDE> Sponsor: <Sponsor name, if applicable>
Funded by: < NIH Institute or Center (IC)>
Version Number: v.<x.x>
<Day Month Year>
```

Two entries are conditional. The NCT number is entered if one is available, and the sponsor name if applicable. IND stands for Investigational New Drug and IDE for Investigational Device Exemption, so for a device trial under an IDE application the coordinator labels the sponsor line IDE. The version number takes the form v.x.x, and the date follows it.